A backend engineer at a homewares retailer is adding an assistant to the staff back office. Her app only needs each answer once it is complete, and she would rather not write the code that keeps calling the model and its tools.

The `merchant_agent_sdk` package, in `merchant-agent/runtime-agent-sdk` of Anthropic's anthropics/commerce-agents GitHub repository, fits that case. It runs the merchant agent, the one a business's staff use for back-office work, on the Claude Agent SDK. The SDK handles the loop, caching and skill loading. The package contributes the same static prompt, skills, tool contracts and executor as the `runtime-messages-api` runtime, along with a console that approves changes. Its README recommends choosing it when the host application consumes a finished turn and the SDK's loop is the foundation being built on.